Between two meetings, a solo product counsel at a fitness app company gets a direct message from a product manager who needs a yes, a maybe or a stop. She wants a reply that fits on a phone screen.

For an in-the-flow Slack DM reply to a product manager, the `is-this-a-problem` skill in the product-legal plugin of Anthropic's `claude-for-legal` repository defines a short form:

```
[✅ Fine | ⚠️ Needs a look | 🛑 Hold]

[One sentence: the call and why.]

[If ⚠️: what the look involves, how long]
[If 🛑: who to talk to, when]
```

The verdict comes first, and a single sentence then gives the call and its reason. A ⚠️ reply adds what the look involves and how long it takes. A 🛑 reply adds who to talk to and when. The form is brief because the skill's goal is speed: the product manager wants an answer, not a memo.